The Rill plugin, listed in the Claude marketplace for the Rill business intelligence platform, includes eight specialized skills that together cover the full Rill development workflow. Their names are rill-development, rill-model, rill-metrics-view, rill-explore, rill-canvas, rill-connector, rill-rillyaml and rill-theme. Each handles one area, such as project structure, data models, dashboards, connectors, project settings or theming.